**Faster scaffolding or direct OAuth + REST for a Zoom server integration**

Users planning a server-side Zoom integration with auth, webhooks and API calls together have two paths, and the partner-built Zoom plugin instructs Claude to ask which one they want at the outset. The direct OAuth + REST path uses the skills `oauth` and `rest-api`, adding `webhooks` or a product skill where required. The faster-scaffolding path relies on Rivet SDK, a Node.js framework, and uses `rivet-sdk`, `oauth` and `rest-api`. The `zoom-general` skill calls this question its optional Rivet SDK planning checkpoint.